Client SDKs on Claude Platform are client libraries that let a program call the Claude API from its own language. Python, TypeScript and C# each have one with reference documentation, and other languages do too. The quickstart, for instance, sets up the Rust SDK with these commands:

```bash
cargo new claude-quickstart && cd claude-quickstart
cargo add anthropic
cargo add tokio --features macros,rt-multi-thread
```

Java, PHP and Ruby also appear in the quickstart, each with a short program that sends Claude a message.